# Review notes on a Claude Tag rollout plan

A team on the Claude Enterprise plan drafted a plan for Claude Tag, the beta feature (Team and Enterprise plans) that lets people tag @Claude in Slack and hand it work. Four lines needed correction.

> "Add the legal team's credentials at the workspace level."

Workspace access applies to every public channel in the Slack workspace, which is broader than this plan intends. To keep a sensitive connection to a smaller group, add it at the private channel level. A channel set up for legal work then keeps its tools and memory separate from an engineering channel.

> "Restrict usage by switching Member Access to role-based."

This is half of the procedure. In **Organization settings > Claude Tag**, set Member Access to "Only members whose role allows it", and also grant the "Claude Tag in Slack" capability to a custom role. The option is available here because the organization is on the Enterprise plan.

> "Warn users that tasks may stop partway, with no notice, when the budget runs out."

Remove this warning. Work that would exceed a Claude Tag spend limit is declined and is never silently cut short. Tell users instead that they can request more from their admin from within Slack, and that the alert identifies whether the limit or the available balance caused the block.

> "Estimate cost from the number of employees."

Headcount is the wrong basis, because Claude Tag spend depends on usage. A Primary Owner or Owner can track it in the per-channel breakdown found in the admin console's usage settings.